**My Flutter video app just sits there when a user tries to enter a Zoom session. Sometimes it errors out instead. Where should I start looking?**

The Flutter troubleshooting guide in the Zoom plugin for Claude, part of its Video SDK skill, gives three checks for a join that fails or stalls. First, validate the JWT token, looking at both how it is generated and whether it has expired. Second, make sure that `sessionName` and the other join config fields are valid. Third, verify the order of operations: initialization of the Zoom Video SDK has to have completed before the app calls `joinSession`.